**Q: What does "invisible modifications" mean in the k12-lesson-differentiation skill?**

"Invisible modifications" is rule R6 in the science reference of Anthropic's `k12-lesson-differentiation` skill. It keeps the phenomenon, the investigation and the core explanation task the same across levels, so that only the supports differ. All tiers investigate with the same materials and procedure. In the integrated lesson plan, the shared investigation and phenomenon appear once under "ALL STUDENTS." The tier blocks show only what differs: scaffolds, conferring prompts and extension. They reference the investigation instead of restating its full text.